**Q: My agent runs on Claude Haiku 4.5. Do I have to write the context size into my system prompt so it knows how much room it has?**

You don't. Claude Haiku 4.5 and Claude Sonnet 4.5 are the only two models with context awareness, meaning they track their remaining context window during a conversation. For these models the Claude API adds the total window size to the system prompt of every request:

```xml
<budget:token_budget>200000</budget:token_budget>
```

The value 200000 equals the 200k-token context window that both models have. There is no setting to turn on, and your code never sends this tag. Other models don't receive it. For an explicit budget elsewhere, use task budgets (beta) on a model that supports them. Note that Claude Sonnet 4.5 is retired on Anthropic-operated platforms, while partner-operated platforms set their own schedules.